**Q: After updating our Claude Code self-hosted runner, git behaves differently in lifecycle hooks and commits aren't signed. What changed?**

Claude Code 2.1.283 (September 25, 2026) changed the git that the self-hosted runner's lifecycle hooks use in three ways. It skips a repository's Git LFS `pre-push` hook, it ignores a system `core.hooksPath` that is writable, and it does not sign commits without `--configure-git`. The third change explains your unsigned commits.

The release also changed how `GIT_SSL_CAINFO` and `GIT_SSL_NO_VERIFY` are handled under Anthropic-managed git. The runner's own git always verifies Anthropic's git route, and warning lines say what applies where. Read those warnings if you set either variable.